**Time to last token (TTLT) and output length**

Time to last token (TTLT) is how long it takes to receive the entire final response from the Claude API. Because the model writes output tokens one at a time, each token it doesn't write shortens TTLT, and that includes thinking tokens. An application that needs only a decision and a one-line reason gains nothing from paragraphs of explanation around them; that text is time the user shouldn't have to wait.